**Some of our members have Chat and Cowork unified turned on. How does the Claude API's beta organization analytics lay out one person's activity there? Is chat mixed in with Cowork sessions?**

The two are held separately within one object. `BetaAnalyticsChatCoworkUnifiedMetrics`, in the beta organization Analytics API, describes activity in Chat and Cowork unified for one user on one day. Its `chat` field holds chat activity, and its `sessions` field holds Cowork session activity.

Two related types describe each kind of activity: `BetaAnalyticsChatCoworkUnifiedChatMetrics` for chat and `BetaAnalyticsChatCoworkUnifiedSessionsMetrics` for Cowork sessions. Both cover activity recorded while members had Chat and Cowork unified turned on.